**Q: Do I need to track down third-party MCP servers for GitHub, Microsoft 365, or web search if we use Claude Desktop on 3P?**

You don't have to hunt for them, because servers for Microsoft 365, web search, and GitHub ship inside the Claude Desktop on 3P app. They're called built-in connectors. Other MCP servers, such as your own internal search or ticketing service, you deploy as remote (HTTP or SSE) or local (stdio) managed servers. In Claude Desktop 20.24353.0 or later, remote server changes can apply without a restart, but when the server is built in, the app still asks the user to restart.